Amara founded a small soap company around handmade products and personal relationships with her buyers. She would like help researching new markets, making sense of her customer records, and running daily operations, yet she worries that leaning on AI will pull the company away from what she started it for.

Claude Academy's "AI Fluency for small businesses" addresses both the tasks and the worry. It teaches the 4D Framework (Delegation, Description, Discernment, and Diligence) and applies it to everyday business tasks like research, customer data, and operations. It does so with attention to staying true to the business's mission and values. The three task areas on Amara's list are the same ones that the resource names as examples. She can reach it through the collection "Claude for small business" on Claude Academy, where it appears under "Start here".